**Authorization endpoint** names the OAuth URL where a member signs in, and in a Claude Enterprise MCP tunnel setup its caller is the member's browser. It has to be public or on a corporate network that the member's device is on. It can't sit on a tunnel hostname, because those hostnames accept connections only from Claude. This shapes the sign-in test for a tunneled MCP server: run it from a device that can load the authorization endpoint.